**Searching settings, sorting skills by tokens and reloading usage data**

To order Claude Code's `/skills` list by token count, press T, and press it again to toggle that sorting back off. If usage data fails to load with an error, R tries again. Pressing / starts search mode. All three are default keys in the `Settings` keybinding context, where T runs `settings:sortByTokens`, R runs `settings:retry` and / runs `settings:search`. Those action names are what you map keystrokes to when customizing the shortcuts.